**Which position should a client save when events arrive shuffled?**

Lena writes the client for a build-monitoring agent. Events sometimes reach her out of order, so she began writing logic to work out which saved position was safe to resume from after a crash. With webhook delivery in the Model Context Protocol Events Extension (SEP-3415, created 2026-10-05, status Final), that logic can go.

The `cursor` in a webhook body is an opaque, server-defined value, and it does not mark that event's own position. It is a safe-to-persist watermark: every event at or before it has been acknowledged by the endpoint or abandoned by the MCP server. Shuffled arrival therefore cannot make the client store an unsafe value.

Lena persists every `cursor` she receives. When her client refreshes the subscription by calling `events/subscribe` again, it supplies the most recently received one. For event types without replay, the server may send `cursor: null`, leaving nothing to save.